**Exit code `3` of the MCP Inspector CLI**

Exit code `3` means that authentication failed or is required when the MCP Inspector CLI talks to an MCP server. The `code` in the stderr JSON envelope identifies the case:

- `auth_required`: a 401/403 response or an SDK authorization error.
- `oauth_error`: an OAuth error from the authorization server, such as a declined consent or `invalid_grant`.
- `oauth_timeout`: no OAuth callback arrived before the deadline.
- `step_up_declined`: a step-up was declined.
- `insufficient_scope`: a re-authorization still lacks the required scopes.